**I'm new to this. I heard the Claude API can send OpenTelemetry spans, but how does it know where to send them?**

You tell it by adding a *destination*. In Claude API OpenTelemetry export, a destination is a saved configuration that holds two essential things: the OTLP endpoint of your observability platform, and the way the API should authenticate with that endpoint.

Before you start, collect the endpoint's address and its credentials, such as an API key for the observability platform. Then add the destination from your organization's OpenTelemetry settings page in the Claude Console. Adding it is what lets you receive the spans that the API emits for model requests and for the tool uses it runs.